The `servers/`, `lib/` and `config/` directories of enterprise-devops, the sample Claude Code plugin in the plugin-structure skill's advanced example (plugin-dev plugin, anthropics/claude-plugins-official), hold its supporting code and settings. `servers/` contains the plugin's own MCP servers: kubernetes-mcp, terraform-mcp and github-actions-mcp. Shared code goes in `lib/`, split into `core/`, `integrations/` and `utils/`. In `config/`, the `environments/` folder has production.json, staging.json and development.json, and `templates/` has deployment.yaml and service.yaml.